**Q: Our planning notes for Enterprise Frontier Safeguards say `us-east-1` in one place and `us-east-2` in another. Is one of them a typo?**

Both are correct, because they apply to different things. When you set up Enterprise Frontier Safeguards (EFS, in beta) on Claude Platform on AWS, Anthropic recommends `us-east-1` for the Amazon S3 bucket that serves as your customer-owned storage. Separately, it recommends `us-east-2` for the **AWS region** setting of the workspace itself, which avoids network transfer costs. The workspace recommendation is not a requirement, and you can pick another region. Decide carefully before you create the workspace, though, since its region can't be changed afterward.